After a network drop, a client has to work out which calls it still owes an answer. Checking only the newest idle event can leave some out, since calls also wait on the client during `running`. Picking up after the last event seen is unsafe as well, as an earlier event may have become readable after a later one. For Claude Managed Agents with async tools (beta), the fix is a full read: list the session's threads, then every thread's events from the beginning.